**Q: Our ops team has a nightly cron job that prunes all unused Docker volumes on every host. Any problem adding the machine that runs self-hosted Claude Managed Agents?**

Yes, keep that host out of the job if it runs this command:

```
docker volume prune --all
```

Never run it on the Docker host of a self-hosted Claude Managed Agents stack. It deletes the files of live sessions that are between turns. A session's sandbox stops when the session is idle, but the session still needs its `/workspace` volume for the next turn. A session that continues without the volume gets new clones of its repositories and none of its other files.

The Docker Compose stack removes volumes on its own schedule, for example within about 1 hour of a session being archived.